The 4D Framework is the structure that Claude Academy's "AI Fluency for small businesses" uses to build practical AI collaboration skills in small business owners and staff. It has four parts, each beginning with the letter D: Delegation, Description, Discernment, and Diligence. The resource that teaches it belongs to the Claude Academy collection "Claude for small business".